**Question from an auditor:** In our control inventory I've written "all uploads to Claude are gated by file checks; bypass not possible." Please confirm the wording.

**Answer:** That wording overstates it on both counts. File checks, a beta Inference hooks feature for Claude Enterprise, let your AI security server allow or deny some uploads on claude.ai. They don't reach every Claude product or every route by which content gets to Claude, and an upload type that Anthropic doesn't list as covered might not be checked at all. They also aren't a hard boundary: a member who deliberately tries to get around the check can succeed. Something like "covered claude.ai uploads are screened; coverage is partial and can be bypassed" would be accurate.